**Q: I built this agent, so I assumed I could always unpause it. It got paused overnight on our self-hosted Claude Managed Agents server and I can't. Who can?**

An administrator can. When the pause came from risk detection or from an administrator, only an administrator is able to resume the agent, so send the request to one.

If the agent's page has no **Resume** at all, risk detection might be off on the server. It's off, for instance, when you use your own authorization service, when the server is set up for several tenants, or when `risk_detection.serve` is `false`.

A resume may not last. If the agent still meets the rule for pausing agents automatically, the next check can pause it again.